Priya runs platform tooling for a game studio whose developers reach Claude on Amazon Bedrock through the Claude apps gateway. Her team already built a set of content filters in AWS, and she wants them checked on every model request without asking forty engineers to change anything.

The place to attach them is the upstream, the entry in `gateway.yaml` that tells the gateway where inference goes. Adding a `guardrail` block to a `provider: bedrock` upstream applies that Amazon Bedrock guardrail to every inference request the gateway sends through it. The gateway server needs Claude Code v2.1.281 or later.

```yaml
upstreams:
  - provider: bedrock
    region: us-east-1
    auth: {}
    guardrail:
      id: gr-abc123
      version: "1"
```

The gateway reads `gateway.yaml` once, at startup, so Priya restarts it. She also grants `bedrock:ApplyGuardrail` to the principal that signs the requests. By default the gateway adds no input tags, so filters that Bedrock applies only to tagged input don't run.